Prompt injection and data exfiltration become possible avenues of attack when a Model Context Protocol (MCP) server can ask the client to obtain LLM completions on its behalf. The feature that grants servers this ability is Sampling. Among the features deprecated by SEP-2577 (created on 2026-04-14), namely Roots, Sampling and Logging, it was ranked as the one with the greatest security sensitivity, and its removal was expected to lower that risk.